When an event arrives saying that an agent was archived or a deployment changed, the application still has to request that resource with `GET` to see its fields. Claude Managed Agents webhooks (beta) send just the event `type` and `id`, a design that avoids stale data on retries and holds delivery size down. One group needs no follow-up request: after `deployment.deleted`, `agent.deleted`, `session.deleted` or another deletion event, nothing remains to fetch, so the event is the last word.